A config sync script for a hotel concierge agent fills every unused field with `null` before pushing an update. After one deploy, delegation to helpers that had been off for weeks was back on.

Claude Managed Agents (beta, header `managed-agents-2026-04-01`) treats a missing value and `null` differently in an update that keeps the `multiagent_20261001` type. Leave a setting or field out, and the stored value survives. Send `null`, and it returns to its default along with everything inside it, whatever was stored. Since `subagents` (delegation) and `workflows` (dynamic workflows) default to enabled, `null` turns them on. The script should omit untouched settings, and switch delegation off again like this:

```json
{
  "multiagent": {
    "type": "multiagent_20261001",
    "subagents": { "type": "disabled" }
  }
}
```

It then stays off until another update turns it on, and `workflows` behaves identically. This type is not available on Amazon Bedrock.